# Questions about what the hosted commerce-agents shopping agent can reach

These answers cover the `shopping-agent/managed-agents` directory of Anthropic's commerce-agents repository, which runs the shopping agent on the Managed Agents API (beta).

**Does the hosted agent hold the store's data?**
No. Anthropic's platform runs the loop and keeps the session, and the repository provides skills, prompt and tool contracts, but commerce data stays behind an MCP (Model Context Protocol) server that the business hosts. The agent sees only that server's response to each call.

**Which calls can it make to that server?**
The `storefront` server offers thirteen tools:

- Products: `search_products`, `get_product_details`
- Cart: `get_cart`, `add_to_cart`, `update_cart_item`, `remove_from_cart`
- Preferences and memory: `get_preferences`, `save_memory`, `recall_memories`
- Orders: `get_orders`, `get_order_status`
- Policies and fulfillment: `search_policies`, `get_fulfillment_options`

A tool added to the server later is unusable until the manifest enables it.

**How is networking configured?**
The quick start posts this body to `https://api.anthropic.com/v1/environments`:

```json
{"name": "commerce",
  "config": {"type": "cloud", "networking": {"type": "limited", "allow_mcp_servers": true,
             "allowed_hosts": ["<YOUR_HOST>"]}}}
```

The request's headers include `x-api-key`, `anthropic-version: 2023-06-01` and `anthropic-beta: managed-agents-2026-04-01`.

**What keeps the tool definitions consistent?**
The MCP server loads its descriptions from `shopping_agent.tools.registry` at startup, and the custom tools in the manifest `agent.yaml` are derived from that registry. The system prompt `system.md` is derived from `shopping_agent.prompt`. `scripts/check.py` compares the custom tools, the prompt and the README's tool lists with their sources. Skill edits reach the next deploy because the manifest references `../../skills/`.